**Q: I build my own skills by asking Claude to write them. Since they aren't third-party, the security scan skips them, right?**

No. In a Claude Enterprise organization with skill and plugin scanning turned on, skills you create with Claude are checked for malicious content too, and this happens each time you save them. One exception depends on the date: skills you created with Claude and saved before November 13, 2026 aren't scanned. Those older skills keep working as they are. The next version you save of such a skill goes through the scan.